**Where the reasoning behind single-cell QC choices is explained**

Why are MAD-based (median absolute deviation) thresholds better than fixed cutoffs, and when and how should filtering parameters be adjusted? Questions like these about single-cell RNA-seq quality control (QC) are answered in one document. The same document describes every QC metric and its importance, how to read QC histograms, violin plots and scatter plots, what to consider about gene annotations in different species, and advanced matters such as doublet detection and ambient RNA correction. It is `references/scverse_qc_guidelines.md`, supplied with the single-cell-rna-qc skill in the bio-research plugin of Anthropic's knowledge-work-plugins repository.